**Supplying a Bedrock bearer token at runtime**

An administrator may be unwilling to place a long-lived Amazon Bedrock key in the managed profile for Claude Desktop on 3P. The app can obtain the bearer token another way: from an executable that writes the token to stdout at runtime. Such a program is called a credential helper, and the administrator points the app at it by setting `inferenceCredentialHelper`.